Blast radius, for a tool call in a self-hosted Claude Managed Agents sandbox (beta), equals the permissions of the process that executes it. Custom tools and MCP servers that you serve from the sandbox follow the same pattern and run with the worker's permissions. Two measures shrink the radius: apply least privilege to the process user, and mount only those directories that the tools require.